Homework time at the Lin household covered two subjects in one evening: Yaw's older child had a question about savings growing over time, and the younger one was learning the elements. Yaw wanted something the kids could poke at. Both topics happen to be the examples Anthropic gave when it announced Claude's in-line visualizations, in beta, on March 12, 2026. Asking Claude how compound interest works produces a curve to play around with. Asking about the periodic table produces an interactive visualization in which the user can click around for more details. Both appear directly in Claude's chat response.